In a newsletter editor built on the Claude API, Claude writes a full draft by passing it as the input to a tool that the developer defined for saving drafts. Writers see an empty editor until the whole input is complete, and then a long article appears at once.

Eager input streaming, also called fine-grained tool streaming, addresses this. It applies to user-defined tools and lets an application show a long tool input while the model is still writing it.

With it enabled on the draft-saving tool, the developer can fill a preview pane as the input arrives, so writers begin reading the opening paragraphs early. The streamed input can arrive as invalid JSON, so the application must account for that before it runs the tool. Whatever happens early should be reversible: a preview can be cleared, whereas sending the newsletter to subscribers cannot be undone.